A communications manager at a construction firm has one hour with leadership to settle what is uncertain in the company's generated brand guidelines. She needs to know which items to raise first.

In the Brand Voice plugin for Claude Cowork, built by Tribe AI, the scoring methodology links confidence levels to open questions and says that Low confidence sections should generate them. Priority depends on the level and the kind of problem:

- Low confidence + conflict = High Priority open question
- Low confidence + gap = Medium Priority open question
- Medium confidence + minor inconsistency = Low Priority open question

Every open question includes a recommendation that, if confirmed, would raise that guideline section's confidence score. The manager can open the meeting with the High Priority conflicts and ask leadership to confirm each recommendation.